`ListenerConfig` is the type of the `config` object exported by the listener template in the listener-creator skill, part of Anthropic's Email Agent Demo. It has five fields: `id` is a unique, descriptive identifier, `name` is a human-readable label for UI display, `description` is optional, `enabled` is set to `true` so the listener starts enabled, and `event` holds the event type.

```typescript
export const config: ListenerConfig = {
  id: "unique_listener_id",
  name: "Human Readable Name",
  description: "What this does",
  enabled: true,
  event: "email_received"
};
```